Claude Code with standard retention can access Covered Models, such as Claude Fable 5, which require 30-day data retention. In two setups, that use falls outside Anthropic's Business Associate Agreement (BAA). The first is Claude Enterprise without the HIPAA configuration applied to Claude Code (local mode) and Cowork (local mode). The second is a first-party (1P) API organization. Neither is an Eligible Service under the BAA, so protected health information (PHI) must not be submitted through them.